Charging money for copies is compatible with "free software" when the word free refers to freedom and not to price. Under that reading, four assurances matter: the ability to distribute copies, access to source code, the ability to change the software or reuse pieces of it in new free programs, and knowledge that all of this is allowed. The Free Software Foundation states these design goals in the preamble of the GNU General Public License version 3, reproduced in the anthropics/skills third-party notices.